A bootcamp student starts his first Claude Code cloud session without changing any settings. He has heard that these sessions have restricted internet access, so he plans to commit all his dependencies into the repository in case installs fail.

For dependencies from registries on the default allowlist, he can drop that plan. The **Default** cloud environment uses **Limited** network access with **Allow package managers** checked. Its sessions reach the default allowlist, which covers package registries, cloud provider APIs, container registries, and common development domains.

**Limited** still means filtered. Outbound traffic through the session's network goes only to hosts on the environment's allowlist, so a request to an unlisted host, such as his personal server, can fail with a `403` or a DNS error like `ENOTFOUND`.